**Need a mock for unit tests. What JSON does the Claude API send once the tier's monthly spend cap is hit?**

Return HTTP 429, with no `retry-after` header, and this body:

```json
{
  "type": "error",
  "error": {
    "type": "rate_limit_error",
    "message": "You have reached your API usage limits: your organization has crossed its monthly API usage threshold, set based on your organization's API tier. You will regain access on 2026-09-01 at 00:00 UTC.",
    "details": { "error_code": "enforced_spend_limit_reached" }
  },
  "request_id": "req_018EeWyXxfu5pfWkrYcMdjWG"
}
```

The message explains that the organization passed the monthly usage threshold that its API tier sets, and it names the moment access returns. The date and the `request_id` above are sample values, so your assertions should not depend on them. For the Messages API, assert on `error.details.error_code` being `enforced_spend_limit_reached`, which is what separates this response from an ordinary rate limit with the same `rate_limit_error` type.